**How to close out a de-escalation**

De-escalation means bringing a support issue back from the team it was escalated to. The customer-escalation skill in Anthropic's customer-support plugin, which packages escalations for engineering, product or leadership, lists four steps to take once an agent has decided to de-escalate.

1. **Notify the team you escalated to.** If the issue went to engineering, engineering hears that it is being de-escalated.
2. **Update the ticket with the resolution.** The ticket should show how the issue ended.
3. **Inform the customer of the resolution.** Updating the ticket and telling the customer are separate steps.
4. **Document what was learned.** The skill asks for this record so that it is available for future reference.

The fourth step connects to the last of the seven best practices that close the skill. That practice is to document everything about an escalation, on the grounds that the escalation trail is valuable for detecting patterns and improving process.

The other six practices on the list are to quantify impact, include reproduction steps for bugs, be clear about what is needed, set and communicate a deadline, maintain ownership of the customer relationship, and follow up proactively. The third step above is consistent with the ownership practice, which keeps support responsible for the customer relationship even after the technical issue has been escalated.